A greeting-card company created a workspace for its print-automation service account and assumed the account was now confined to it. Meanwhile, the unreleased holiday verse guidelines were uploaded to the Default Workspace as a custom Agent Skill, a folder of instructions and resources for Claude.

On the Claude API, that service account can still reach them. Every service account, and every user whose organization role allows API access, can use the Default Workspace in addition to any workspace they are added to. Joining a specific workspace adds access and takes none away. An API key with access to a workspace can read, use and delete all custom Skills in it.

The guidelines need a dedicated workspace instead of the Default Workspace, and the company should access them only with keys scoped to that dedicated workspace.